# Decision guide: where to make a Claude Tag change

Claude Tag settings live at three levels, or Claude Tag scopes. The channel is nearest, its workspace comes next, and the organization's Slack defaults are broadest. A code channel or a channel shared across an Enterprise Grid can have an additional level.

**The change is an organization-wide default.** Ask an organization owner to make it in claude.ai, mostly on the **Slack** page. The Claude Tag API can't write the Slack defaults.

**The change covers a workspace or a channel and should be automated.** Use Update Slack Workspace or Update Slack Channel. The API is in beta under the header `experimental-claude-tag-2026-10-21` and requires a Claude Enterprise organization.

**An owner prefers to edit a channel by hand.** The same settings are at **Organization settings > Claude Tag**, under these labels:

- **Enable Claude Tag in this channel** is `enabled`.
- **Channel instructions** is `instructions`.
- **Model** is `model`, and **Environment** is `environment_id`.
- **How should Claude work in channels with guests** is `guest_policy`.
- **How Claude participates** is `reply_mode`.

**The change concerns how Claude takes part in a channel.** Set `reply_mode`, a reply mode object, on each channel. Broader levels don't pass it down, and it's `null` for a channel that stores none.

**The change is standing guidance for every session.** Write `instructions` at the level that it should cover, keeping in mind that text from all levels is joined, broadest first. A Bundle's instructions, labeled **Instructions** in claude.ai, are separate from these settings and shouldn't be confused with **Channel instructions**.